Print.com BV describes the audience for its Print.com connector for Claude with three examples: a print reseller pricing a job, a franchise business ordering a run of flyers, and a creative professional ordering a banner. For users like these, Print.com says, the connector turns the question "what would this cost and when could it arrive?" into an answer they can act on within a couple of messages.